**Retiring a certificate the team no longer uses**

During a quarterly cleanup, a systems administrator called Beatriz finds an old certificate on one of her company's tunnels and wants to set it aside. Her instinct is to look for a delete request, but the four certificate operations in Anthropic's Tunnels API are create, get, list and archive.

Archive Tunnel Certificate is the one she uses. It is a `POST`, sent to the certificate's own path with `/archive` added at the end:

```
POST /v1/tunnels/{tunnel_id}/certificates/{certificate_id}/archive
anthropic-beta: mcp-tunnels-2026-06-22
```

Beatriz fills in `{tunnel_id}` with the tunnel's identifier and `{certificate_id}` with the old certificate's identifier. The `anthropic-beta: mcp-tunnels-2026-06-22` header is required. Since the Tunnels API is in research preview and may change without a deprecation period, she marks this step in her cleanup runbook as one to recheck before each run.